`usageTags` ("Tags") is a beta managed-configuration key in Claude Desktop on 3P (third-party deployments), available since version 18.57950.0. It is an array of objects, each defining a tag that users add to projects and, if you allow it, to chats and sessions. The tags are for your OpenTelemetry collector or model provider. Each object requires a `name` of up to 64 letters, digits, dots, hyphens and underscores.

```json
{"usageTags": [{"name": "client"}]}
```

This `client` tag is sent as `claude.project.client`, for chats and sessions too.